**We're on Claude Platform on AWS. Can I just reuse my `api.anthropic.com` file upload command as is?**

No, the host and credentials change, and the AWS example adds a workspace header. The path is still `/v1/files`, the Upload File endpoint:

```bash
curl https://aws-external-anthropic.$AWS_REGION.api.aws/v1/files \
    -H 'Content-Type: multipart/form-data' \
    -H 'anthropic-version: 2026-10-21' \
    -H "Authorization: Bearer $ANTHROPIC_AWS_API_KEY" \
    -H "anthropic-workspace-id: $ANTHROPIC_AWS_WORKSPACE_ID" \
    -F 'file=@/path/to/file'
```

Three variables need values. `AWS_REGION` becomes part of the hostname, `ANTHROPIC_AWS_API_KEY` is sent as the bearer token, and `ANTHROPIC_AWS_WORKSPACE_ID` identifies the workspace through the `anthropic-workspace-id` header. The multipart content type, the `anthropic-version: 2026-10-21` header and the `file` form part match the direct Claude API command.